**Quick one: which entries can trigger a repository error on a Claude Tag Bundle update? All of them, or just new ones?**

Repository errors come from a request that contains an added repository entry, and they have status `400`. The Claude Tag API counts an entry as added if it isn't in the same list in a current read.

The words "same list" matter, because a Bundle has two: `repositories` for write access and `read_only_repositories` for read-only access. An entry that a current read shows only in `read_only_repositories` counts as added when you send it in `repositories`. Codes in this group include `repository_not_available`, `repository_read_only` and `repository_writable`. The API is in beta and available to Claude Enterprise organizations only.